**Q: My understanding is that the risk and stress results sit inside the Portfolio Review part of the prep doc, not in an appendix at the end. Correct?**

Correct. The /pre-meeting skill of Claude for Financial Advisors puts the rule as "Fold, don't append." Results from the portfolio analytics platform become content inside Portfolio Review and never form a trailing section of their own. They appear as three separately labelled pieces: **Volatility & risk drivers**, **Stress test impact** and **Allocation vs. closest model**. Each can be omitted independently, so a read that didn't come back is left out alone without dragging the other two out. Fund-health ideas and risk flags go elsewhere, folding into Talking Points as plain-English points.